**What Enters the Early Reachability Audit's Inventory**

The Early Reachability Audit is stage 2 of the attack-surface-analysis skill in Anthropic's Claude Security plugin for Claude Code. It builds an inventory of code that an attacker can reach "early", meaning before one of three boundaries: authentication, victim interaction, or the protocol state transition that should gate the code. Being early is not enough. A path is admitted only when it is also sensitive, complex, or both, and the two criteria must be recorded as evidence, not impressions.

Sensitivity concerns consequence. A path is sensitive when what it does makes a defect there high-consequence, which covers seven kinds of work:

- parsing or decoding attacker-controlled input such as protocol messages, certificates, compressed payloads and file formats
- cryptographic operations on material the attacker supplies
- memory allocation or indexing driven by attacker-controlled lengths and counts
- credential handling and the authentication decision itself
- changes to session or connection state that persist across messages
- privilege operations, process creation or filesystem access that the input influences
- execution inside the most privileged process rather than in a sandboxed or privilege-separated child

For each property a path has, the audit records the code that shows it.

Complexity is judged "by measures, not adjectives". Six measures are recorded as numbers per item: the lines of code reachable on the path; the cyclomatic complexity of its functions; how many message or record types the dispatch point accepts; the nesting depth and the count of length or count fields in the formats parsed; the allocation, free and pointer arithmetic sites on the path, in memory-unsafe languages; and the state variables written before the boundary.